**Launch checklist for a tool-using agent on the Claude Messages API (Python SDK)**

Use this list for an agent that mixes server tools, such as code execution, with strict tool use. It assumes Resumable Messages (beta) is not enabled.

**1. Failed requests have their own path.** The call to `client.messages.create(...)` sits in a `try` block. An `except anthropic.APIStatusError as e:` clause uses `match e.status_code:`, with `case 429` for an exceeded rate limit and `case 500` for a server error. Checks such as `response.stop_reason == "max_tokens"`, which signals truncated output, stay in the `try` block.

**2. Every response is routed by `stop_reason`,** the field that says why generation ended:

| Value | Handler |
| --- | --- |
| `tool_use` | Tool handling |
| `max_tokens` | Truncation handling |
| `model_context_window_exceeded` | Context-limit handling |
| `pause_turn` | Pause handling |
| `refusal` | Refusal handling |

**3. Schema mismatches never reach a tool.** Structured outputs and strict tool use can, rarely, yield a response that doesn't fit your schema. On models later than Claude 5.5, `schema_enforcement_failed` can flag it. The agent drops that response without running its tool calls.

**4. Pause handling is bounded.** `pause_turn` means the server-tool loop hit its iteration limit. Confirm that the retry code:

- iterates with `for _ in range(max_requests):`, using a cap such as 5
- passes the same `tools` each time, for example `{"type": "code_execution_20250825", "name": "code_execution"}`
- passes `container=container_id`, which starts as `None` and becomes `response.container.id` whenever `response.container` is set
- appends `{"role": "assistant", "content": response.content}` after each pause
- returns as soon as `response.stop_reason != "pause_turn"`